Consensus estimates, key metrics to watch, and bull/base/bear scenarios are the contents of the pre-earnings analysis that one equity-research command in Claude for Financial Services asks Claude to build. Before writing it, Claude is told to load the `earnings-preview` skill. The command that gives these instructions is also called `earnings-preview`, and it lives in the equity-research vertical plugin of Anthropic's GitHub repository `anthropics/financial-services`. According to the README, nothing in that repository constitutes investment, legal, tax, or accounting advice.